**`last_checked_at` in the External Storage status**

`last_checked_at` is a read-only string on the `anthropic_beta_external_storage` resource in the Anthropic Terraform provider. It gives the time when the bucket's latest recorded check ran, in RFC 3339 format. The attribute exists under `status.active`, `status.available` and `status.draining`. In each of those blocks it sits beside `healthy`, the boolean that says whether the bucket passed that check.